JSON outputs accept two ways of describing the target structure on Claude Platform: a JSON schema, or a type written in the developer's programming language. The description is sent with the request, and the JSON comes back in the response's text content block. A match is not certain, because in rare cases a response might not fit the schema. On models later than Claude 5.5, a stop reason can indicate when that has happened.